Ten tools named for meetings appear in one Claude marketplace listing. Two have "notes" in the name (`meetings_notes`, `meetings_update_notes`), and two have "transcript" (`meetings_transcript`, `meetings_transcript_search`). The other six are `meetings_create`, `meetings_export`, `meetings_search`, `meetings_share`, `meetings_stop`, and `meetings_tag`. This set belongs to Meeting.ai, the connector that gives Claude access to the meeting summaries, transcripts, and visual notes of a user's Meeting.ai account.